**Design note: agent building blocks in the Anthropic Python SDK**

*Context.* Our Python agent may draw on several features of the Anthropic Python SDK. This note records when each one entered the SDK so that we can set a version floor.

*Running tools.* Tool running helpers were added in 0.68.0 (2025-09-17). The tool runner could handle server-side tools from 0.76.0 (2026-01-13), so the later number applies if the agent uses them.

*Managing context and memory.* Context management features came with 0.69.0 (2025-09-29). Version 0.72.0 (2025-10-28) extended context management with the ability to clear thinking, and 0.86.0 (2026-03-18) added support for filesystem memory tools.

*Skills.* Support for agent skills dates from 0.71.0 (2025-10-16).

*MCP.* For the Model Context Protocol (MCP), 0.84.0 (2026-02-25) introduced conversion helpers covering three kinds of object: tools, prompts, and resources.

*Claude Managed Agents and the advisor tool.* Version 0.92.0 (2026-04-08) added support for Claude Managed Agents. The advisor tool followed on the next day in 0.93.0 (2026-04-09), and that release added it as a beta.

*Options.*

| Design | Latest dependency | Floor |
|---|---|---|
| Tool runner with server-side tools, agent skills, clearing thinking | server-side tools | 0.76.0 |
| The above plus MCP conversion helpers | MCP helpers | 0.84.0 |
| The above plus filesystem memory tools | memory tools | 0.86.0 |
| Claude Managed Agents | Managed Agents support | 0.92.0 |
| Claude Managed Agents plus the advisor tool | beta advisor tool | 0.93.0 |

*Decision.* The first iteration uses the tool runner, MCP conversion helpers and filesystem memory tools, which sets the floor at 0.86.0. Adopting Claude Managed Agents would raise it to 0.92.0.